Section 5, Study Population, of the NIH/FDA protocol template in the clinical-trial-protocol skill (Anthropic's anthropics/healthcare repository) takes no text directly under its heading. Content belongs in its subsections, which should describe the study population and how participants are recruited. The template adds that the population should be appropriate for the clinical trial phase and for the development stage of the study intervention, meaning the drug, biologic or device under study.